**Q: I figured the ban on forced tools was a Fable quirk. My Claude Mythos 5 code can keep `{type: "tool", ...}` after upgrading, yes?**

No, it has to go in both migrations. Whether you move from Claude Fable 5 to Claude Fable 5.2 or from Claude Mythos 5 to Claude Mythos 5.2, a forced `tool_choice` of `{type: "any"}` or `{type: "tool", ...}` returns a 400 error.

Use `{type: "auto"}`, name the tool in an explicit instruction, and set `strict: true` on the tool so the call matches your schema. If you forced a tool only to get schema-valid JSON, switch to JSON outputs.

One exception applies: in an organization with customer-managed encryption keys, neither strict tool use nor JSON outputs is available for these two models. There, keep `auto` plus the instruction and validate the tool input yourself.